Some code attached to a Python Claude Agent SDK agent should run when the model decides it is useful, and some should run at a fixed moment regardless of what the model decides. The first kind is a tool: the model sees it and chooses to call it mid-turn. The second kind is a Python callback that the SDK triggers by itself on a lifecycle event, for instance just before a user message is sent, and it stays invisible to the model. The SDK calls this second kind a hook.